Error `0x80073CFB` ("The provided package is already installed") appears when `Add-AppxProvisionedPackage` alone is run on a Windows device whose one installed Claude Desktop package has the same `Version` as the offline package for Claude Desktop on third-party (3P). The failed command also removes the standard package's provisioning. Anthropic's `Install-Claude.ps1` doesn't make the switch either: if the package is provisioned, it prints "Nothing to do.", exits with code 0, and leaves the standard package in place. Follow the separate procedure for replacing a package when the versions match.